**One task, two repositories, a single session**

A change to an API often has to land in both the server code and the client code. Claude Managed Agents does not cap a session at one GitHub repository, so both can be mounted together: `https://github.com/org/backend` under `/workspace/backend`, and `https://github.com/org/frontend` under `/workspace/frontend`. Java code using the beta API describes each repository as a separate session resource, and the field that gives each one its own location is `mountPath`.